**Where geo and data-handling settings show up after a Workspace update**

To see which inference geos a Workspace permits after updating it on the Claude API, look for three values. An example response from the beta Update Workspace endpoint gives `"unrestricted"` for `allowed_inference_geos`, `"global"` for `default_inference_geo` and `"us"` for `workspace_geo`, all grouped under `data_residency`. Whether Anthropic's human review applies, and where safeguards data and transcript copies go, is reported in three objects that each carry a `type`. These are `human_review`, `safeguards_storage` and `transcripts_storage`, and they sit under `inference_data_privacy`.

```json
"human_review": {
  "type": "disabled"
}
```